Is the choice between values or between types? That question picks the right helper when a field in Claude's structured outputs (replies bound to a JSON schema) has alternatives. A difficulty that is only easy or hard chooses among fixed values, which the Claude Ruby SDK writes with `Anthropic::EnumOf[:a, :b]`. An answer that may be numeric or textual chooses among types, written with `Anthropic::UnionOf[T1, T2]` and mapped to the JSON Schema keyword `anyOf`.

```ruby
class QuizItem < Anthropic::BaseModel
  required :difficulty, Anthropic::EnumOf[:easy, :hard]
  required :answer, Anthropic::UnionOf[Float, String]
end
```